Suppose a partner's product has a dropdown menu, and one entry is backed by Claude Managed Agents, a beta feature of Claude Platform. The partner wants a label that names Claude and complies with Anthropic's branding guidelines. For dropdown menus the guidelines state a preference among the allowed forms, and the preferred label is "Claude Agent".